`CreateAgent`, `ListAgents`, `UpdateAgent` and `ArchiveAgent` each map to one Claude Managed Agents route on Claude Platform on AWS: `POST /v1/agents`, `GET /v1/agents`, `POST /v1/agents/{id}` and `POST /v1/agents/{id}/archive`. The fifth IAM action, `GetAgent`, maps to two routes, `GET /v1/agents/{id}` and `GET /v1/agents/{id}/versions`. Policies write them with the `aws-external-anthropic` prefix, and CloudTrail logs all five as Data events.